An esports organizer's bot has Claude copy match results from tournament bracket sites. Its developer reads that the toolset has 31 actions but sees only 27 offered, and asks whether to switch on the rest.

The Claude API's browser use tool is added with one entry in `tools`:

```json
{ "type": "browser_toolset_20260801" }
```

That entry declares 31 member tools. Four are disabled by default and appear only once enabled: `javascript_exec`, `file_upload`, `read_console` and `read_network`. Leave `javascript_exec` and `file_upload` off unless the task needs them; copying scores from rendered brackets can rely on default members such as `read_page`.

For the handlers, each call's `input` is exactly the parameters listed for that member. Where `tab_id` is optional and Claude omits it, the call applies to the active tab.